**Request-parameter check at the start of a Claude cost search**

The request-parameter check compares the parameters that an app sends to the Claude API against the current API surface. It belongs at the start of an eval-driven cost-reduction search, alongside the review of prompt text, and it comes before any measurement that will be kept. Legacy parameters corrupt later comparisons just as dated prompt content does, so a model and effort search run on top of them yields numbers that cannot be relied on. The model-migration guide is the reference for the check.